**Five mistaken beliefs about federating Google Cloud workloads to the Claude API**

Workload Identity Federation (WIF) exchanges a Google identity token for a Claude API access token. These assumptions about it are wrong.

*"Each Google Cloud product needs its own issuer."* A single federation issuer with `issuer_url` `https://accounts.google.com` and `"jwks": {"type": "discovery"}` serves Cloud Run, Cloud Functions, App Engine, GCE and GKE with Workload Identity. Discovery mode fits because Google's OIDC discovery document is public. Federation rules are what separate one workload from another.

*"The Console wizard and the Admin API want different settings."* The **Google Cloud** tile under **Connect workload** on `platform.claude.com/keys/workload-identity` creates the issuer, the Anthropic service account and the rule. The Admin API takes the same values.

*"An email address identifies a Google service account for good."* Someone can delete the account and later create a new one under the same address. A rule that pins `sub`, the numeric unique ID, next to `email` is protected, because the replacement account has a different ID.

*"The 401 body explains the refusal."* A failed exchange can return `authentication_error` with only `Authentication failed`. The deny reason is on `platform.claude.com/keys/workload-identity?tab=history`. On the Google Cloud side the usual culprit is a token lacking `email`, and requesting it with `format=full` adds the claim.

*"One exchange lasts for the whole job."* The access token comes with `expires_in` in seconds. A shell script that outlives it must refresh on a timer and repeat `POST /v1/oauth/token`.